**Q: For a deal comps slide, my understanding is that the Pitch Agent's pitch-deck skill wants multiples recomputed from the deal data, not just lifted from a report. Correct?**

A: Correct. The skill's content mapping reference in anthropics/financial-services says multiples on a transaction comparables slide "should be calculated from transaction data, not just copied." The formula in its verification question is EV ÷ Metric: enterprise value divided by revenue for EV/Revenue, or by EBITDA for EV/EBITDA. The summary statistics (mean, median, high and low) also require calculation, and they have to be computed across all transactions in the table. A related check asks whether all relevant transactions from the source data are included.